Mei-Ling leads a data team that is adding a second kind of agent, and she needs to know which files to create and who owns each one.

In the `openshell-policy` quickstart in Anthropic's claude-quickstarts repository, each kind of Claude Managed Agents agent gets a folder `policy/profiles/<p>/` with three files. `ceiling.yaml` sets the most network access any session of that kind may hold; a person owns it and signs it. `policy.yaml` holds the starting grants, and `task.md` sits beside them. The public keys trusted to sign ceilings are listed in `policy/signers.yaml`.

What every sandbox needs, whatever its profile, lives in `policy/base.yaml`. That file is `../openshell/policy.yaml` from the neighboring NVIDIA OpenShell demo, with the API's host and port turned into placeholders. A test holds the two files to the same grants.